Augmenting human software engineers rather than replacing them was the vision from the outset at Augment Code, according to co-founder Scott Dietzen. He reasoned that people deeply understand how software should evolve to meet business needs. In the same Anthropic case study, CTO Igor Ostrovsky said the company was building agents able to accomplish larger tasks independently while gaining a deeper understanding of organizational knowledge and data.